**Named on laptops, anonymous in the cloud**

Desmond operates cloud sessions of Claude Code for a consultancy, mounting plugins from a seed directory. On laptops, cost tied to one plugin's remote tool server is labeled clearly. In his cloud sessions the same server reads "custom".

The label is `mcp_server.name` on Claude Code's OpenTelemetry cost counter, `claude_code.cost.usage`, naming the MCP server whose tool result a request consumed. From v2.1.312, a remote server with a fixed URL that is declared by a plugin from Anthropic's official marketplace appears verbatim, in the form `plugin_<plugin>_<server>`. The companion attribute `mcp_tool.name` can still read `"custom"` in that case.

The server name is replaced with `"custom"` when the plugin's marketplace copy didn't come from Anthropic's registered source, and a copy mounted from a seed directory is such a case. Setting `OTEL_LOG_TOOL_DETAILS=1` makes both attributes carry real names.